`rate_limits` in Python and `rateLimits` in TypeScript and PHP are the SDK members that expose the Rate Limits API of the Claude Admin API. Each Anthropic SDK has the member in two places: directly under the organization for organization limits, and under the organization's workspaces for workspace limits.

```text
Python      client.organization.rate_limits
            client.organization.workspaces.rate_limits
TypeScript  client.organization.rateLimits
            client.organization.workspaces.rateLimits
PHP         $client->organization->rateLimits
            $client->organization->workspaces->rateLimits
```